**URL format of the Claude Science package mirror settings**

The Claude Science package mirror settings for the conda channel and the pip index each store an HTTPS URL consisting of scheme, host, any non-default port, and path. Neither setting accepts a username or password, a query string or a fragment in the URL. The Compliance API reports the URL as saved, in the `claude_science_package_mirror_conda_channel_changed` and `claude_science_package_mirror_pip_index_changed` updates. A placeholder address of the accepted shape:

```
https://mirror.example.com:8443/packages
```